Setting an automatic reply, editing a mail filter or category, managing a draft, sending a message, or moving one to Deleted Items all change something in Outlook. So do creating, updating, or deleting a calendar event and inviting attendees. For a work or school account, Claude does these things only if the organization has enabled write actions for the Microsoft 365 connector. Without them, Claude can still search email threads and the Archive folder and find times for meetings.